After picking out a set of Claude Enterprise members, such as the top spenders, you can look up their caps together instead of one at a time. Each returned row pairs the cap (`amount`) with spend so far in the period (`period_to_date_spend`), and the member is named in `scope.user_id` when `scope.type == "user"`. The Spend Limits API call for this batch lookup, in the Python SDK, is `spend_limits.effective.list`:

```python
client = anthropic.Anthropic()

limits = client.beta.organization.spend_limits.effective.list(
    user_ids=["user_01AbCdEfGh", "user_01JkLmNoPq"], limit=100
)

for row in limits:
    if row.scope.type == "user":
        print(row.scope.user_id, row.amount, row.period_to_date_spend)
```